Support for compaction, a beta Claude API feature that automatically summarizes earlier context server-side when input tokens reach a trigger (150K by default), covers these models:

- Fable / Mythos 5, 5.1 and 5.2
- Opus 4.6 and later
- Sonnet 4.6 and later

A model such as `claude-opus-5-6` falls within the Opus range, and `claude-fable-5-2` falls within the Fable range. An Opus or Sonnet version older than 4.6 is outside the supported list.